**Q: Prerequisites for Step 4 of the clinical-trial-protocol skill?**

Six files are required before Step 4 (operations and statistics) of the clinical-trial-protocol skill in Anthropic's life-sciences repository can run:

- `waypoints/intervention_metadata.json`, which must contain the `protocol_template` field from Step 2
- `waypoints/01_clinical_research_summary.json`
- `waypoints/02_protocol_foundation.md`, holding Sections 1-5 from Step 2
- `waypoints/03_protocol_intervention.md`, holding Sections 6-7 from Step 3
- `waypoints/02_protocol_metadata.json`, which must show `step_3_status: "completed"`
- `scripts/sample_size_calculator.py`, used for the sample size calculation

Five of the six sit in the `waypoints/` folder, and the sixth is the calculator script. For the two metadata files, existence is not enough, since each has a condition on its contents.